If you already have a simulated device booted, Claude can install your app on it from a Claude Code Desktop session on macOS, where the public beta iOS Simulator pane shows the running app. And when Claude is the one that boots a device, you can find that same device in Apple's own tools. On Xcode 27 it appears in Device Hub, and otherwise it appears in Apple's Simulator app.